**Q: I figured a timestamp is a timestamp. My MCP App widget uses `Date.now()` when the server's `createdAt` hasn't arrived yet, and compares it with the keys from the other copies in the Claude conversation. Is anything wrong with that?**

Yes, the wrong copy can end up live. In the supersession election, the copy with the larger key counts as the newest and the others disable themselves. A server `createdAt` from a tool call made hours ago is always smaller than a fresh client timestamp. Whichever instance happened to fall back to `Date.now()` would therefore be wrongly marked as live.

If your widget falls back to client time while it waits for the server key, tag the key with its source (`"server"` or `"client"`) and refuse to compare a client value against a server value.